Lena, a designer who writes some front-end code, dislikes the terminal and would like to use Claude Code in a desktop app. Her employer has no claude.ai accounts and buys Claude through AWS Marketplace, which makes its provider Claude Platform on AWS.

Claude Code Desktop normally requires a Claude subscription, but it is a partial exception. Claude Desktop on 3P runs the Code tab on cloud providers, and that gives Desktop partial support on Amazon Bedrock, Microsoft Foundry, Google Cloud (Google managed), Claude Platform on AWS, and Google Cloud (Anthropic managed). On Amazon Bedrock and Microsoft Foundry it is the only route to Desktop.

Two of the five providers carry a version requirement: Claude Platform on AWS and Google Cloud (Anthropic managed) need Claude Desktop v19.9903.0 or later. Lena's provider is one of them, so she should ask IT for Claude Desktop on 3P at that version or newer.